**I heard Claude writes the first incident report when CI breaks at Anthropic. Is that really true?**

That matches what Sachin Malhotra, an engineer on Anthropic's Continuous Integration (CI) team, reported in his article of August 18, 2026. At that date, Claude Tag, the product that puts Claude in the team's Slack channels, had been the on-call first responder for CI/CD failures at Anthropic for several months. According to Malhotra, Claude authored the first situation report in every recent incident that had one. The qualifier matters: the claim covers recent incidents for which a situation report was written. He added that Claude typically published its first analysis within 15 minutes.